The comps-analysis skill in Anthropic's anthropics/financial-services repository includes 75th and 25th percentile rows in the statistics of a comparable company ("comps") analysis and gives a reason for them. Quartiles, it says, show the distribution of a metric across the peer group and not just an average. Its example is a valuation multiple: the 75th percentile figure indicates what "premium" companies trade at.